One way to find out which Apple Health categories Claude can see is to ask about a single data type, such as step count or sleep. If a category turns out to be missing, open Settings > Health > Data Access & Devices > Claude and check whether it has been shared. Plan and location matter as well, since only US users on Pro, Max, or Ultra plans qualify. These checks help diagnose absent or partial health data in the beta health features of Claude for iOS.